A cardiology group's revenue analyst keeps finding draft claims that list old conditions nobody treated that day, or two codes for one diagnosis. He wants to know what last review could catch these.

Step 4 of the `icd10-cm-skill`, in Anthropic's Claude for Healthcare plugin (`anthropics/healthcare` on GitHub), has Claude walk its draft list of ICD-10-CM diagnosis codes once before answering. A code is kept only if all three of these hold:

1. The note shows that the condition was evaluated, managed or treated at this visit.
2. The specificity is exactly what the note documents: unspecified if the note is undetailed, detailed if it is documented.
3. The code is the only one on the list for that diagnosis, at full billable length and taken from a lookup result.

When two codes describe the same diagnosis, Claude is to delete one before answering.